The learner workbook is one of the assets in the Claude Academy course AI Fluency for pK-12 Train the Trainer. A trainer hands it to the people they train, and those participants are its audience. The other two pieces of the kit, the deck and the facilitator guide, serve a different reader, since both are meant for the trainer who leads the workshop.